**Rule tools in the JupiterOne connector for Claude**

The JupiterOne connector, which lets Claude users create and evaluate detection rules in natural language, provides eight tools that concern rules:

- `create-inline-question-rule`
- `update-inline-question-rule`
- `evaluate-rule`
- `list-rules`
- `get-rule-details`
- `list-rule-evaluations`
- `get-rule-evaluation-details`
- `get-rule-evaluation-query-results`

Like every action of the connector, these run with the user's existing JupiterOne user permissions.